Some agents at the legal document delivery company ABC Legal need to begin as soon as an event occurs, such as a court returning a document or a new job coming in, while others run on an hourly, daily or weekly timer. Each kind has its own template, event-driven or scheduled, and both are kept in dedicated git repositories. Together they make up the Claude Managed Agents starter kit that Brandon Fuller, the company's CTO, spent a week building.